Clearing the spending cap with a null value worked fine for a pet supply store's developer. Trying the same trick on the asynchronous tool setting of the daily restock agent returns a 400 error.

These two fields of a scheduled deployment in Claude Managed Agents (beta) behave differently. Sending `null` for `budget` removes the per-run cap, but a request that sends `null` for `async_tools` is rejected with a 400 error. Async tools, which can add runtime and token costs to each run, are switched off with an explicit `{"type": "disabled"}`. In Python:

```python
client.beta.deployments.update(
    deployment.id,
    async_tools={"type": "disabled"},
)
```

Each session copies the `async_tools` value when it starts. A restock session already in progress therefore keeps the old value, and the change takes effect from the next run.